# Small values that matter in an MCP tunnel deployment

Several failures in MCP tunnels on Claude Platform (research preview) come down to a single string or file mode. The entries below contrast a plausible wrong value with the working one.

**Audience in the Helm chart.** The setup component authenticates to the Tunnels API through a federation rule, and the audiences must match. *Wrong:* leaving the chart default, `api.anthropic.com`, when the rule says `https://api.anthropic.com`. *Right:* setting `api.wif.audience` to the rule's value, scheme included.

**Mode of the TLS key.** *Wrong:* `0600`, which the non-root proxy container can't read, so it exits with `open /data/tls.key: permission denied`. *Right:* the result of `chmod 644 data/tls.key`.

**Host of `authorization_endpoint`.** This applies when back-end OAuth calls go through the tunnel because a source-IP allowlist guards the authorization server. *Wrong:* moving every URL in `/.well-known/oauth-authorization-server` to the tunnel. *Right:* `authorization_endpoint` remains `https://<your-allowlisted-host>/authorize`. The tunnel serves the rest: `issuer` is `https://auth.<tunnel-domain>`, `token_endpoint` is `https://auth.<tunnel-domain>/token`, and `registration_endpoint` is `https://auth.<tunnel-domain>/register`. The document also lists `["S256"]` under `code_challenge_methods_supported`.

**Issuer advertised by the MCP server.** In that same arrangement, *wrong* is naming the public hostname as the authorization server. *Right* is a `/.well-known/oauth-protected-resource` response that references the tunnel hostname:

```json
{
  "resource": "https://mcp.<tunnel-domain>",
  "authorization_servers": ["https://auth.<tunnel-domain>"]
}
```

**The proxy's `tunnel_domain`.** *Wrong:* anything other than the assigned domain, which produces `no route for host`. *Right:* the exact domain from the tunnel detail page, followed by `docker compose restart mcp-proxy`.